A plugin developer at a publishing house has a puzzle. Her new manuscript-database connection passed its check in the terminal and appears in the desktop app's list, yet Claude can't use it for the editors.

After adding a remote MCP (Model Context Protocol) server to a plugin's `.mcp.json` for Claude Desktop on 3P, there are two checks. The first runs in the terminal, pointed at the plugin's own folder:

```bash
claude plugin validate <plugin-folder>
```

The second is trying the server inside Claude Desktop. The app runs its own version of Claude Code, and that version can skip an entry that the terminal's version accepts. A skipped server is still shown as a connector even though Claude can't use it, so seeing it listed proves nothing. She needs to have Claude use the server in the app before calling the work finished.